# Worked Example: A Shelter Lookup at RAINN, Today and With the Planned Sidebar

RAINN (the Rape, Abuse & Incest National Network) staffs its National Sexual Assault Hotline with support specialists, who are trained, trauma-informed professionals. Asked by Anthropic about his roadmap, CTO William Bondurant said the next thing he wants to build is a real-time search sidebar for those specialists, in the style of the Claude plugin that appears in Excel, Word or PowerPoint. He described it as a future build.

**The situation.** Someone needs to know where the nearest shelter is in a given city.

**How it works today**
1. The specialist leaves the conversation and turns to the information database RAINN maintains internally.
2. The specialist looks up the local resource.
3. The specialist comes back to the conversation with the answer.

**How it would work with the sidebar**
1. The specialist asks the sidebar a question.
2. The sidebar answers from RAINN's own information database and surfaces the address.
3. The survivor doesn't wait.

Bondurant's other example was the statute of limitations in a given state, which requires the same detour today.

**Conditions on the design.** The sidebar would store nothing, and Claude would never read the survivor's side of the conversation. These limits match what Bondurant said already holds at RAINN: every channel is encrypted end to end, and survivor conversations remain in RAINN's own environment and are never sent to the AI tools it builds with.

**Who talks to the survivor.** A person does, in both versions. RAINN does not place AI in front of the survivor and does not use a bot for triage. Bondurant said the mission is to put a survivor in contact with a trained human: "Everything Claude does at RAINN is on the way to that connection, not in place of it."